# Briefing: NVIDIA OpenShell support in Claude Managed Agents

**What was announced.** On Sep 28, 2026, Anthropic's Claude changelog published an entry titled "Claude Managed Agents now works with NVIDIA OpenShell." According to the entry, NVIDIA OpenShell can serve as the runtime for self-hosted sandboxes in Claude Managed Agents (public beta), controlling what an agent can access and do.

**Status and audience.** The entry carries the Beta label, and the account type that it lists is API.

**What stays the same.** Isolation did not arrive with this announcement. A sandbox is the isolated environment in which an agent works, and agents built with Claude Managed Agents already worked in isolated sandboxes before the OpenShell option was announced.

**What is new.** The change concerns the self-hosted kind of sandbox. For one of these, OpenShell can now be the runtime (public beta). Anthropic describes two results for a team that sets it up this way: the team can limit what an agent can do, and it can review what the agent did.

**License.** OpenShell is open source, and its license is Apache 2.0.

**Disclosure.** The two companies have a financial relationship, and the announcement says so. Anthropic closed the Sep 28, 2026 entry with the statement "NVIDIA is an investor in Anthropic."